`allowImplicitToolCalls` is a hypothetical parameter that SEP-1577 (created 2025-09-30) floated for Model Context Protocol (MCP) sampling requests, assuming servers were to get any control over a client calling tools from other servers by itself:

```typescript
CreateMessageRequest.params.allowImplicitToolCalls = "none" | "thisServer" | "allServers"
```

It was out of scope for the SEP. The idea was possibly similar to what `includeContext` set to thisServer or allServers may have been intended to mean. The SEP flagged cross-server tool calls as carrying high potential for privacy leaks or abuse.